**Q: My script calls Claude Code with `-p` and comes back with `oauth_org_not_allowed`. What is that?**

That code is how Claude Code's `-p` non-interactive mode reports that your organization has disabled Claude subscription access. The Claude Agent SDK uses the same `oauth_org_not_allowed` code for it. The matching human-readable error is "Your organization has disabled Claude subscription access for Claude Code", and it means the API isn't accepting subscription logins for your Claude organization. No local setting, environment variable, or CLI flag restores that access. Have your admin enable Claude Code access, or switch the script to a Console API key.